# Worked Example: Reading One Item from `anthropic_beta_bedrock_memories`

Suppose a configuration uses the Anthropic Terraform provider's `anthropic_beta_bedrock_memories` data source to list a memory store, and one returned item has the path `/projects/foo/notes.md`. Four questions about that memory can be answered from its fields.

**Where does it live?** The `path` field gives the memory's hierarchical location within the store. Like every path, `/projects/foo/notes.md` begins with `/`, is unique within its store and cannot exceed 1,024 bytes. Paths are case-sensitive, so `/projects/foo/Notes.md` would be a different path.

**How should it be referred to?** Use `id`, a value of the form `mem_...`. If the memory's path later changes, the `id` remains what it was. This is also the value to pass when retrieving, updating or deleting the memory.

**Which version is current?** A memory version, identified by a `memver_...` ID, holds a memory's content. The item's `memory_version_id` points to the version that holds the current content. No flag on a version marks it as the latest, so anyone holding several version IDs finds the current one by comparing each against `memory_version_id`.

**When did it last change, and who changed it?** The `updated_at` field gives the time of the last change and `created_at` gives the time of creation, both in RFC 3339 format. The author is recorded elsewhere: follow `memory_version_id` to the version it references and read that version's `created_by`.